Archiving and deleting a memory store are distinct operations in the Claude Platform's beta Bedrock API. The first is `POST /anthropic/v1/memory_stores/{memory_store_id}/archive` (Archive a Memory Store), and the second is `DELETE /anthropic/v1/memory_stores/{memory_store_id}` (Delete a Memory Store). That second path also serves retrieval with `GET` and updates with `POST`. Adding a new store or viewing the list is done at `/anthropic/v1/memory_stores`, using `POST` for Create a Memory Store and `GET` for List Memory Stores.